Claude Startups is Anthropic's program for founders who are building companies on Claude. On October 6, 2026, Anthropic announced that it was expanding the program and opening it to more companies. A week later, in an update dated October 13, 2026, Anthropic said that the current cohort was full and that it was not accepting new applications at that time.